**Separating test inputs from expected answers**

Scoring a ticket classifier requires the inputs it will see, the answers it should give, and the set of possible categories. The Claude Cookbook guide "Classification with Claude" (May 19, 2024), written in Python, splits its 68 insurance test examples into two parallel lists: the ticket texts go into `X_test` and the expected categories go into `y_test`. The category names are drawn from the training data, by collecting the unique values in the `"label"` column of the training DataFrame `train_df`. That list is stored as `labels`.

```python
labels = list(set(train_df["label"].unique()))
```